**Asking for questions that let an interviewee show what they know**

An interviewer may want questions that draw out detailed, insightful answers and give the interviewee room to display knowledge, experience and critical thinking skills. Those goals can be stated to the model directly, together with a request that the questions be thoughtful, open-ended and grounded in the supplied context. The Claude Cookbook notebook on Deepgram transcription, published April 10, 2024, writes them into the system prompt, the `system` parameter of its Anthropic Python SDK call to `claude-opus-5-5`, while a Deepgram transcript provides the context.